**Naming a Claude Code session that runs in the cloud**

A Claude Code session that starts from a fresh clone of your repository and doesn't read `~/.claude/` on your machine is called a cloud session. Earlier material called it a "web session" or used "Claude Code on the web" for it. Today those ideas are kept apart. The session itself is a cloud session, while the browser interface at claude.ai/code is the only thing that "Claude Code on the web" refers to.